A count, a date, a config value or a transaction hash has to back each problem flagged during a review of a TRES Finance rollup rule. No mutation is executed in such a review, and no new rollup or optimization is suggested, since proposing those falls to the tres-rollup-rules skill. What remains is measuring impact and flagging issues, which is the whole remit given to Claude by tres-rollup-review, a skill in the TRES Finance plugin for Claude Code.